A Salesloft AI email task is a RoomieAI-written email that its owner reviews and sends from Salesloft. The contact-actions skill in the Common Room plugin, part of Anthropic's knowledge-work-plugins repository, handles message drafts differently for this destination than for other enrollments. Here the drafts are a preview only. The skill tells Claude to omit messages from the run and to tell the seller to edit the email in Salesloft before sending it.